Which hive lost its queen in spring, and which one was treated for mites? A beekeeping cooperative's advice agent cannot say, because each session begins blank. The developer has been pasting a hand-kept summary into every new conversation.

Memory stores in Claude Managed Agents replace the pasted summary. A memory store is a collection of text documents that an agent reads and writes, so that information persists across sessions. The agent can record hive notes after one visit and read them at the next.

The cooperative runs the agent's tool calls on its own server through a self-hosted sandbox, and memory stores work there as well. In that setup your worker, the process that runs the session's tool calls, downloads the memory store into the sandbox and syncs it back to the store.